**We pick tools per request and dump a config dict into the system prompt. Could either of those explain zero cache reads? No errors anywhere.**

Both could. Claude API prompt caching is a prefix match: any byte change in the prefix invalidates everything after it. Such changes are called silent invalidators, and the symptom is `response.usage.cache_read_input_tokens` staying at zero across repeated requests that should share an identical prefix. A varying tool set is one of them, and `json.dumps()` without sorted keys is another. Also check the system prompt for `datetime.now()` or a UUID. Keep the tool set fixed, and sort the keys when you serialize in Python:

```python
import json

config = {"tone": "brief", "locale": "en"}
system_text = "Settings: " + json.dumps(config, sort_keys=True)
```